An IT specialist has a working Claude Desktop configuration on a managed laptop and wants to bring it into the Admin Console without retyping each setting. A colleague will do the import, so he has to send a file.

For third-party (3P) deployments, Claude Desktop v4.23118.0 (2026-11-05) added a "JSON config (redacted)" export to Setup on managed devices, made for importing into the Admin Console. He opens Setup on the managed laptop and chooses that export. The values of API key, token and header settings are masked in the file. The masking covers those settings, so before he shares the file he should check the URLs, arguments and text fields in it himself.